`np.nan_to_num` is the core of the cleanup that the scvi-tools troubleshooting guide in Anthropic's bio-research plugin gives for NaN or Inf values, which it attributes to missing values or corrupted data. The guide first counts NaN, Inf and negative entries, then sets NaN and Inf to 0, clips negatives, and writes the matrix back in CSR form.

```python
import numpy as np
from scipy.sparse import csr_matrix

X = adata.X.toarray() if hasattr(adata.X, 'toarray') else adata.X
print(f"NaN count: {np.isnan(X).sum()}")
print(f"Inf count: {np.isinf(X).sum()}")
print(f"Negative count: {(X < 0).sum()}")

X = np.nan_to_num(X, nan=0, posinf=0, neginf=0)
X = np.clip(X, 0, None)  # Ensure non-negative
adata.X = csr_matrix(X)
```